An MCP server can be running normally and still fail to connect to Claude. Two examples are a hostname whose DNS answer is a private IP address and a firewall or WAF (web application firewall) rule that stops Anthropic's requests. Either one prevents the connector's handshake from finishing. Any incomplete handshake, network failure or not, is reported on claude.ai and in the Claude desktop app with the message "Couldn't reach the MCP server."